An outdated formatting preference sitting in a Claude Managed Agents memory store (public beta) can be removed by your own application code, outside any agent session. The target is identified by its `mem_...` ID, not by its path. To tie the removal to the content you last saw, pass that content's hash as `expected_content_sha256`. The Python SDK method is `memories.delete`:

```python
mem = client.beta.memory_stores.memories.retrieve(memory_id, memory_store_id=store.id)
client.beta.memory_stores.memories.delete(
    mem.id,
    memory_store_id=store.id,
    expected_content_sha256=mem.content_sha256,
)
```